**Pull request description: one request builder for all routed Claude models (Python)**

*Why.* Our service routes a single Claude API conversation across several models and replays `thinking` blocks under preserved thinking. A replayed block is *prefix-checked*: the API verifies that the conversation before it has not changed. We kept a fixed prompt and tool set per model. That breaks the check whenever one model prefix-checks blocks written by another, even though neither prompt ever changes on its own.

*Before:*

```python
request = {
    "model": model,
    "system": PROMPTS[model],
    "tools": TOOLSETS[model],
    "messages": history_for(model),
}
```

*After:*

```python
messages = history
if model in REJECTS_SYSTEM_ROLE:   # our own list of such models
    messages = [m for m in history if m["role"] != "system"]

request = {
    "model": model,
    "system": SHARED_SYSTEM,
    "tools": SHARED_TOOLS,
    "messages": messages,
}
```

*What changes.* Models that check each other's blocks now receive identical `system` and `tools`. Every model also gets the same `messages`; the only permitted difference is leaving out `role: "system"` messages for a model that rejects them.

*What does not change.* Routing stays on. A turn sent to an older model that cannot read a newer model's blocks still runs without that reasoning (`model_binding_mismatch`). We accept this for now. The alternative is to pin each conversation to the model that produced its thinking, which avoids the mismatch.

*Note for reviewers.* Do not rely on the request-pair diffs recorded from the old code. With per-model prompts, such a diff may mark an accepted pair as broken or a rejected pair as clean. Any pair used as evidence has to be confirmed by sending it to the API.